**A sister company's ID gives a 404**

Yuki, a developer at a regional division of a manufacturer, holds an Admin API key with the `read:plugins` scope. She tries to look up who was given a Plugin at a sister division by adding that division's ID to her request, and gets a 404.

On List Plugin Shares (`GET /v1/organizations/plugins/{plugin_id}/shares`) in the Claude Plugins API, her key may pass only its own organization's ID as `organization_id`. Any other organization returns 404. The exception is a `read:org_audit` or `read:compliance_org_data` key created for all of a parent organization's linked organizations, which can name a child of that parent. Yuki asks the headquarters team, which holds such a key, to run the lookup.

One related rule applies: a key with no organization of its own must always pass `organization_id`. The Plugins API is available to Claude Enterprise organizations only.